**I'm new to accounting and keep seeing "cash and cash equivalents." What counts as an equivalent, going by the financial-statements skill in Anthropic's finance plugin?**

The skill defines cash equivalents as "short-term, highly liquid investments with original maturities of 3 months or less." The definition appears in its GAAP notes on the cash flow statement, under ASC 230 / IAS 7. The 3-month limit is stated in terms of the investment's original maturity. You will meet the term in both reference formats that the skill provides in Anthropic's knowledge-work-plugins repository: "Cash and cash equivalents" is the first current asset on the balance sheet, and the cash flow statement ends with its balances at the beginning and end of the period.